The three PDF source kinds in Claude's Messages API each fit a different situation. A URL source suits a PDF hosted online. A base64 source suits a PDF stored on the local system or one that has no URL. A `file_id` source, obtained by uploading with the Files API, suits a large PDF or one used repeatedly, and it keeps request payloads small. The choice is made among the kinds that the platform supports.